Henrik spends a morning refactoring a game engine with Claude Code inside VS Code, and the conversation grows past 200K tokens. He leaves for a long lunch and wonders what will happen to all that history when he comes back and types again.

Idle compaction handles this case. Claude Code version 2.1.314 added it to VS Code and to Claude Desktop's Code tab. When a conversation of 200K+ tokens is left idle, it is summarized. The summary is used on the next message if the prompt cache has expired. Two conditions therefore matter for Henrik: the conversation must be 200K+ tokens and idle for the summary to be made, and the prompt cache must have expired for his next message to use it. A colleague working in Claude Desktop's Code tab gets the same behavior.